A failure class is a label recorded with every failed attempt in an eval of a Claude app. It takes one of four values: refusal, harness-or-serving error, timeout, or genuine failure. The label is needed because zeros with different causes call for different handling, and the score column alone cannot tell them apart.